Files API expiry on Claude Platform is not a guaranteed-deletion control. It sets the time at which an uploaded file expires, after which messages that reference the file fail. In the Claude API Go SDK (1.65.0 or later, no beta header) it is configured at upload with the `ExpiresInSeconds` field of `anthropic.FileUploadParams`. Before relying on it for data handling, a developer should read the File expiration material at `https://platform.claude.com/docs/en/build-with-claude/files.md`.